**Q: When did Claude's tool use become generally available, and on which platforms?**

Anthropic announced general availability on May 30, 2024. Tool use is the capability that enables Claude to interact with external tools and APIs, and the release covered the entire Claude 3 model family. Three platforms carried it at that point: the Anthropic Messages API, Amazon Bedrock, and Google Cloud's Vertex AI. Developers could get started on any of the three that same day. For learning material, Anthropic pointed them to its documentation, a tool use tutorial, and the Anthropic Cookbooks on tool use.